A product-market fit false positive is a pattern in the data that looks like success without being it, and Anthropic's Founder's Playbook advises founders to define what one would look like for their specific product. Its examples are signups without activation, revenue without retention, and initial enthusiasm without repeat usage. Once the data arrives, the guide says to ask Claude to make the adversarial case against the founder's own traction, posing the question "what would a skeptic say about these numbers?"